A ceramics studio owner, Devon, is planning the next few years. The studio's value rests on glaze recipes and firing methods that its own people worked out, and Devon worries that the knowledge could disappear with one employee, become tied to one supplier, or sit in a single file that might be lost.

What If the Steward Built This, a Claude marketplace plugin by Lex from SigmaStudioz, describes an approach aimed at that worry. According to its listing, the plugin works by three ideas: build on what only the team has, guard the core, and "make the work outlive any one person, vendor or copy." For Devon, that means starting from the studio's own recipes and methods, protecting them, and arranging things so that no single employee, supplier or document is the only thing keeping them alive.